Wedding planners using a C# event-management app want Claude's seating plan as a file they can save, and the developer currently copies chat text into a document by hand. Agent Skills, a non-beta feature of the Claude API C# SDK, fits because its output is downloaded as a file.

Two pieces go into a request on the `client.Messages.*` path. The first is a `ContainerParams` object that lists the skills:

```csharp
new ContainerParams { Skills = [new SkillParams { ... }] }
```

The second is the code execution tool class `CodeExecutionTool20260521`. The date suffix deserves attention, since `CodeExecutionTool20260120` is the class listed for a different feature, programmatic tool calling.

Fetching the result takes two steps. The app calls `client.Files.Download(fileId)` with the output file's id, then calls `ReadAsStream()` on the response from that download. The Files API types for `client.Files` live in `Anthropic.Models.Files`.